**Lecture notes: the new-hire analogy for Agent Skills**

A sensible manager doesn't make a new hire memorize the company handbook on day one. The hire learns which guides exist, opens one when a task calls for it, and turns to an appendix only if the guide points there. Agent Skills, the filesystem-based packages of instructions, scripts and resources that extend Claude, follow the same pattern. The design is called *progressive disclosure*, and it has three stages.

Take this directory as the running example:

```
pdf-processing/
  SKILL.md
  FORMS.md
  REFERENCE.md
  scripts/
    fill_form.py
```

`SKILL.md` holds the main instructions, `FORMS.md` is a guide to filling forms, `REFERENCE.md` is a detailed API reference, and `scripts/fill_form.py` is a utility script.

*Knowing that the guide exists.* At startup, Claude always loads Level 1: the `name` and `description` fields from the YAML frontmatter. This costs about 100 tokens per Skill, whether or not the Skill is ever used.

*Opening the guide.* Level 2 is the body of `SKILL.md`, where the procedural knowledge sits: workflows, best practices and guidance. It runs under 5k tokens and enters the context window only once a request matches the Skill's description and so triggers the Skill. A conversation that never touches PDFs never pays for it.

*Turning to the appendix.* The third stage covers everything else in the directory. `FORMS.md`, `REFERENCE.md` and `fill_form.py` wait on disk and are used as needed.

Because each stage has its own loading moment (startup, trigger, need), the context window holds only content that is relevant at that point in the work.